The `?` and `/` keys act as commands in vim NORMAL mode in Claude Code. Pressing `?` shows the help menu, which is vim behavior. Pressing `/` opens history search, giving the same result as Ctrl+R in standard mode. Both apply when vim mode has been enabled through the Editor mode setting in `/config` and the input is currently in NORMAL mode.